**Q: I already handle webhooks and lifecycle events for subagent threads in Claude Managed Agents. How much of that carries over to threads a workflow run creates, and what's different?**

Most of it carries over. In Managed Agents (beta), a dynamic workflow run's threads send thread webhooks like any child thread. Their lifecycle events, meaning `session.thread_created` and the `session.thread_status_*` events, are cross-posted to the primary thread. Message events are not cross-posted. Because those status events share the primary stream, check `session_thread_id` to separate a run thread's status from the primary thread's own.

The difference is the cap. A run's threads don't count toward the 25-child-thread limit. A run has a separate thread limit, and a run that exceeds it ends with `thread_limit_error`.